**Q: Fable 5, 5.1, 5.2: does each release in the Claude Fable family follow the same pattern?**

No, the steps differ. Claude Fable 5 to Claude Fable 5.1 kept roughly the same score on Anthropic's SWE-bench Pro subset at default effort and cost 43% less per solved task. Claude Fable 5.2 at `high` effort went another way on SWE-bench Pro problems: it solved more than Fable 5.1 and cost more per solved task. On a research benchmark the trade reversed, with Fable 5.2 costing less per task than Fable 5.1 at each effort level and scoring lower. Test on your own tasks, and check Fable 5.2's data retention requirements before trying it.